`code_execution_network_egress_enabled` and `code_execution_domain_allowlist_changed` are two update types that the Claude Compliance API can place in the `updates` array of a `ClaudeOrganizationSettingsUpdated` activity (`GET /v1/compliance/activities`). The first records a change to the organization's code execution network access setting, and its `current_value` and `previous_value` are boolean or null. The second records a change to the code execution domain allowlist, and its two value fields are arrays of strings or null.